# Worked Example: A Review Request on a PR With a Failing Test

A developer has an open pull request (PR) in a repository that uses Claude Code Action (anthropics/claude-code-action), the GitHub action that runs Claude on PRs and issues. One test is failing, and the developer tags Claude in a comment:

```
@claude please review these changes, explain why the test fails, and approve the PR if it looks good
```

The request has three parts, and the action's documented capabilities treat them differently.

**The review.** Code review is a supported task: Claude analyzes the PR's changes and provides detailed feedback. That feedback is not a formal GitHub PR review, because Claude cannot submit one.

**The failing test.** Answering questions by analyzing and explaining code is also supported. To look at the failure itself, Claude needs the `actions: read` permission to be configured. With it, Claude can open the workflow runs, job logs and test results for the PR on which it was tagged.

**The approval.** This part falls outside Claude's capabilities. The documentation states that, for security reasons, Claude cannot approve pull requests.

Everything Claude reports appears in one initial comment, which it updates with progress and then with results. It cannot post several comments, so the review feedback and the explanation share that comment. If the developer later asks for a fix, that is within scope as well, since Claude makes simple to moderate code changes on request.